**Q: I upgraded the Anthropic Terraform provider from 0.1.0 and now `plan` says "object required, but have string". What am I supposed to fix?**

A: Version 0.2.0 (2026-12-15) made a breaking change: settings that were strings are written as objects. Until you edit a 0.1.0 configuration, both `validate` and `plan` give that message. The name inside the braces is the old value, in lower case.

In 0.1.0:

```hcl
effort = "high"
permission_policy = "always_ask"
```

From 0.2.0:

```hcl
effort = { high = {} }
permission_policy = { always_ask = {} }
```

Expressions and outputs that read these values need editing too, and you should read the first plan before you apply it.